An administrator deploying an existing or third-party LLM gateway (a forwarding layer for model requests) for Claude Code starts from the checklist "Roll out an LLM gateway for your organization". For protocol details, such as which API formats are accepted or whether `anthropic-beta` must pass through unchanged, that checklist relies on the Claude Code gateway compatibility guide. Individual developers who were handed a credential have a different starting point: "Connect Claude Code to an LLM gateway", which holds per-developer configuration and a troubleshooting table.